To ask Claude about a PDF that is already online, put its address and your question in one user message. The Python SDK example below builds that content and sends it to `claude-opus-5-6` through the Messages API, on a platform that accepts URL sources, such as the Claude API.

```python
content = [
    {
        "type": "document",
        "source": {
            "type": "url",
            "url": "https://assets.anthropic.com/m/1cd9d098ac3e6467/original/Claude-3-Model-Card-October-Addendum.pdf",
        },
    },
    {"type": "text", "text": "What are the key findings in this document?"},
]
message = anthropic.Anthropic().messages.create(
    model="claude-opus-5-6",
    max_tokens=1024,
    messages=[{"role": "user", "content": content}],
)
```

The block doing the work is a `document` whose source has `"type": "url"`.